A budget estimate for a job that mixes short prompts with very long ones needs two sets of rates. An 80K-token prompt is billed at $0.10 / $0.50 per million tokens (input / output), while a 300K-token prompt is billed at $0.50 / $2.50. These are the prices of Claude Haiku 5.5, where the dividing line is 100K prompt tokens. Both example prompts fit within the model's 1M-token context window, and output can reach 128K tokens.